A read-only skill folder, which is common in an installed runtime, can stop Claude from saving a report definition to `saved_reports.md`. Anthropic's small-business plugin forbids two responses in its report-builder skill: dropping the definition, and pretending that it saved. Claude is told to store the definition next to the owner's work, state exactly where it went, and ask the owner to keep the file with their reports and drop it back into the chat next time so the report reruns without questions. That file, written to the working directory, is `report-definitions.md`.